**`tool_reference` to `wait` in a closing `system` message**

A `tool_reference` named `wait`, placed in a `tool_addition` block, re-adds the wait tool after a `tool_removal` block withdrew it in the Claude Messages API. The block goes in a `system` message at the end of `messages`, after the last `user` message:

```json
{
  "role": "system",
  "content": [
    {
      "type": "tool_addition",
      "tool": { "type": "tool_reference", "name": "wait" }
    }
  ]
}
```

It points to the wait tool's entry in `tools`. That entry must stay, since `tool_addition` can't define the wait tool. Without a thread, keep this message on later requests. On a message thread, send the block in the continue request that sends the result.